Do retired projects use up an organization's allowance of Claude Platform workspaces? They do not once their workspaces are archived, because archived workspaces are left out of the count, and so is the default workspace. The remaining workspaces count toward the workspace limit, which is 1,000 per organization by default. Going beyond that number means asking the organization's account team.